**Writing a runbook: how do we rotate the egress gateway's certificate for self-hosted Claude Managed Agents on Kubernetes, and can sessions keep running?**

Sessions can't be running, so schedule it for a time when none are. Rerun the whole install step that creates the certificate authority and the gateway key, with one change: append `--dry-run=client -o yaml | kubectl apply -f -` to each of its four `kubectl create` lines. For example:

```bash
kubectl -n cma create secret tls cma-egress-ca --cert=egress-ca.crt --key=egress-ca.key --dry-run=client -o yaml | kubectl apply -f -
```

Then restart the servers and the gateway:

```bash
kubectl -n cma-server rollout restart deployment -l anthropic.com/role=server
kubectl -n cma rollout restart deployment/cma-egress
```

The step generates a new certificate authority and a new gateway key, so the `egress-ca.key` that you deleted earlier isn't needed. Delete the new `egress-ca.key` too, as that step requires.